**Briefing: preparing for the admin conversation about the On-Call Kit**

**Why an Owner is involved.** Anthropic's On-Call Kit (anthropics/oncall-kit) reaches Slack through Claude Tag, the feature that makes @Claude a member of your channels. Claude Tag is offered on Claude Team and Enterprise plans. The team runs `/invite @Claude` in its incident channel, and an Owner attaches the read-only connections. The kit's `TAG-SETUP.md` separates the do-it-yourself tasks from those needing the Claude org Owner, and it supplies a request message ready to paste, including a suggested pilot spend limit.

**What to know beforehand.** Confirm, for every capability you plan to bind, that a read-only connection exists:

- metrics, such as Grafana or Datadog
- logs
- code host
- pager
- alert channels

An absent connection does not block installation. The kit works around it, and `STACK.md`, the generated capability map, lists what is lost in its Gaps section. The point of checking first is to learn about gaps before the conversation rather than after it.

**What goes in the repository.** The on-call channel reads one repo, usually the team or infra repo. It needs the entire rules block from the kit's `CLAUDE.md`, merged word for word into the repo's own `CLAUDE.md`, plus these items:

- `skills/`, with oncall-setup, triage and handoff (weather is optional)
- `templates/`
- `eval/replay.md`
- `ONBOARD.md`
- `README.md`, because the oncall-setup skill reads it by name

`test-fixtures/` holds the demo and regression test and may be skipped. `hooks/` is also optional and applies to plugin installs only.